Diego generates memory locations from folder names in his museum's catalog, and some of those names have accents, odd spacing or deep nesting. He needs the rules before his script writes hundreds of Terraform blocks.

The rules belong to the required `path` argument of `anthropic_beta_bedrock_memory`, the Anthropic Terraform provider's resource for a text document inside a memory store. A path looks like `/projects/foo/notes.md` and is case-sensitive, so `/Notes.md` and `/notes.md` differ. It starts with `/` and has 1 to 20 segments, and no segment can be empty, `.` or `..`. It cannot contain control characters, format characters, or the line and paragraph separators U+2028 and U+2029. It must be in Unicode Normalization Form C and at most 1,024 bytes long. Diego's script therefore normalizes accented names to that form and counts both segments and bytes.